**Questions and answers on the judgment calls in growth-pulse**

Beyond its numeric cutoffs, the thresholds file for the growth-pulse skill in Anthropic's small-business plugin tells Claude how to interpret what appears in the pulse, the skill's report.

**Is a status color enough to report?**
No. The cutoffs set the color and indicate what deserves attention, and the cause then has to be investigated. The file rejects "Win rate is yellow" in favor of a finding that gives the size of the drop, 22% to 14% in its illustration, and locates it in leads from a trade show list.

**Which fix does the file consider cheapest?**
Response speed. The file says that it merits attention out of proportion to its size because inbound leads go cold fast. A median first response under 1 hour is green by default, 1 to 24 hours is yellow, and a longer wait is red.

**Where does the pulse most often give bad advice?**
In recommending more budget for a channel where cost per lead and spend are both rising. The file treats that pattern as saturation, which extra budget will not fix.

**What are the default campaign return cutoffs?**
Return on ad spend is red below 1.5x, yellow from 1.5x to 3x, and green at 3x or better. Cost per lead is red when rising more than 25%, yellow when rising 0% to 25%, and green when flat or falling.

**Which products get named?**
The top 3 and bottom 3 by revenue are always named. Any product whose revenue moved more than 25% in either direction is flagged.